**`data` and `limit` in the Usage and Cost Analytics API**

`data` in the Usage and Cost Analytics API (beta) is a list of rows ranked by `order_by`. Each row has its own `starting_at` and `ending_at`, dimensions in `group`, and metrics in `usage` or `cost`. Combinations without usage or cost get no row. `limit` counts rows per page, from 1 to 1,000, default 20. The legacy Usage and Cost API differs: its `data` lists time buckets oldest first, empty ones included, each with a `results` list holding dimensions and metrics side by side, and its `limit` counts buckets.